**Q: Lazy question: for the cheap worker in a Claude Managed Agents roster, can I paste in the coordinator's prompt and full tool list and only swap the model?**

Trim it instead. A low-cost worker should have a focused `system` prompt and just the tools its job requires. It runs on its own definition, so what you write there is what it gets. A read-only researcher in Python (beta):

```python
worker = client.beta.agents.create(
    name="Web researcher",
    model="claude-haiku-5-5",
    system="Answer exactly the question you are given. Search and read as much as you need, then report concise findings with a source URL or file path for every claim.",
    tools=[{
        "type": "agent_toolset_20260401",
        "default_config": {"enabled": False, "permission_policy": {"type": "auto"}},
        "configs": [{"name": n, "enabled": True} for n in ("read", "glob", "grep", "web_fetch", "web_search")],
    }],
)
```

The toolset is disabled by default here, and five tools are enabled by name.